Rosa maintains the Kubernetes cluster for a ski resort's lift-pass system and wants Claude to answer staff questions from it. Her Argo CD sync stops partway with a failed setup Job, and she is tempted to delete everything at once.

For an MCP tunnel in Claude Enterprise, the error comes first. She reads it, looks it up among the setup errors, and corrects it:

```bash
kubectl -n mcp-tunnel logs job/mcp-tunnel-setup
```

The order matters because deleting the setup Job also deletes its log. With the error corrected, she clears what the sync left behind:

```bash
kubectl delete job,sa,role,rolebinding,netpol -n mcp-tunnel \
  --field-selector metadata.name=mcp-tunnel-setup
```

If an object stays, she removes its `argocd.argoproj.io/hook-finalizer` finalizer, for example with `kubectl edit`. An install with another name uses that name in place of `mcp-tunnel`. For a research preview tunnel, these steps apply only on release 3.0.0 or later.